# Design note: tracking enforcement history for Claude Platform user profiles

**Goal.** Our support team wants a record of when Anthropic opened and ended enforcement actions, meaning restrictions or bans, on the Claude Platform user profiles that represent our end customers.

**Polling instead of events.** No webhook events exist for these changes. A scheduled job therefore lists user profiles with `enforcement_status[]=restricted` and `enforcement_status[]=banned`, then compares `enforcement_status` and `enforcement_actions` with the previous run. When a profile vanishes from the results, the job doesn't assume that it was cleared, because such a profile either shows no open action or was deleted.

**Pagination rule.** The loop ends only when `next_page` is `null`. An empty page, or one with fewer entries than `limit`, can arrive before the list ends. Stopping there could skip profiles and make them look as though they had dropped out.

**Local storage.** The `enforcement_actions` list holds open actions only, and an action leaves it once it ends. We save every action that the job reads, since that is the way to keep a history.

**Open-ended values.** The `reason` field, which says why Anthropic opened an action, is one of `unsupported_region`, `fraud_or_abuse`, `high_harm`, `usage_policy_violation`, `account_compromise`, or `unspecified`. Anthropic can add values to the enforcement fields, so our schema stores them as plain strings and the job accepts values that it doesn't recognize.

**Known limit.** On Claude Platform on AWS, the enforcement fields don't always report actions. A history built there from these fields can be incomplete.